**Our servers can only reach hosts on an outbound allowlist. Which Anthropic hosts does the back end call for Claude Platform OAuth?**

Two: `auth.claude.com` and `api.anthropic.com`. Claude Platform OAuth (beta) divides its traffic like this:

| Purpose | URL |
| --- | --- |
| Pushed authorization request (PAR) | `https://auth.claude.com/v1/oauth/par` |
| Token requests | `https://auth.claude.com/v1/oauth/token` |
| Revocation | `https://auth.claude.com/v1/oauth/revoke` |
| User profiles, and Claude API requests that bill a customer | `https://api.anthropic.com` |

The authorization endpoint, `https://auth.claude.com/oauth/authorize`, is also on the first host. It is the approval page, so the approving person's browser is what opens it. Allowing only `api.anthropic.com` would cover user profile calls and billed Claude API requests but block PAR, token and revocation calls.